Stable is the status of the tool search tool across Claude's platforms: the Claude API, Amazon Bedrock, Claude Platform on AWS, Microsoft Foundry, and Claude Models on Google Cloud in both the Anthropic managed and Google managed offerings. The tool lets Claude 4.5 and later models load tool definitions on demand. One exception concerns Amazon Bedrock's bedrock-runtime, where it is reached through the InvokeModel API and is unavailable in the Converse API.